Graduate students keep emailing Rafael, who administers his institute's Claude Enterprise plan. They have asked Claude to summarize Anthropic's privacy policy and want to know whether that summary describes their accounts. They started from the wrong document. Claude Team and Enterprise plans are covered by Anthropic's Commercial Terms and Data Processing Addendum, or by the institution's own agreement. Users on these plans should ask their administrator which one applies before questioning Claude about data handling. Rafael's part is to tell the students which document governs their plan. Each student can then start a new chat at claude.ai, give Claude that document in place of the privacy policy, and ask how data is used and stored and whether it is used to train models.